`sms_chatbot` is the Python function in the Claude Cookbook "Tool choice" notebook (published May 15, 2024) that sends a user's message to the Claude API. It passes a system prompt, a `tools` list of tool definitions, a `max_tokens` of 4096, and `tool_choice={"type": "any"}`, which requires Claude to call one of the tools. `MODEL_NAME` is `claude-haiku-5-5` because Claude Haiku 5.5 accepts forced `tool_choice`, which Claude Opus 5.5, Claude Sonnet 5.5, and Claude Fable 5.1 reject with a 400.

```python
MODEL_NAME = "claude-haiku-5-5"

def sms_chatbot(user_message):
    messages = [{"role": "user", "content": user_message}]
    response = client.messages.create(
        system=system_prompt,
        model=MODEL_NAME,
        max_tokens=4096,
        tools=tools,
        tool_choice={"type": "any"},
        messages=messages,
    )
```